# Deciding When to Use Research in Claude

Users on a paid Claude plan (Pro, Max, Team, or Enterprise) can switch Research on or off in Claude on the web, Claude Desktop, or Claude Mobile. The choice comes down to what the feature offers and what it draws from your usage limits. Web search must be on for Research to work.

**What you get**

Claude investigates agentically, choosing its own next step. It conducts several searches that build on one another, looks at your question from different angles without being told to, and works systematically through whatever remains open. A thorough answer arrives in minutes, with citations that are easy to check.

**What it uses**

Research is subject to the same limits as standard Claude conversations. A research session can use up those limits faster, though, because Claude retrieves multiple sources and writes comprehensive responses.

**How to choose**

| Your situation | Sensible choice |
|---|---|
| The question has several angles and open points | Turn Research on |
| You want citations so that you can verify the findings | Turn Research on |
| You don't need multiple sources or a comprehensive response | Leave Research off to avoid the faster use of limits |
| The research part of your work is finished | Disable Research |

Disabling takes one click. While Research is active, a blue indicator sits at the bottom of the chat window, and clicking it turns the feature off.